**The personal account list in Claude Enterprise domain claiming**

The account review view in Claude Enterprise domain claiming becomes available once the admin has verified the company domain. It lists every existing personal Claude account (Free, Pro, and Max) on that domain that isn't already part of the organization. Each entry shows the email address, plan type, account creation date, and last active date, and the list can be exported as a CSV. Admins use it before initiating a claim to understand the scope of the migration and to check which accounts are in the identity provider (IdP).